Tomás needs to ask a powder-coating shop to resend its quote because several required details are missing, and he does not want to reveal what the competing shops offered.

The supplier-quote-request skill in the Claude for Manufacturing plugin marks such a bid `off_format` and has Claude draft a restatement request for the buyer to send. The draft names the missing fields and asks for the bid in the quote package's format. It sits between these markers:

```
=== SUPPLIER EMAIL — SENDABLE — <supplier> ===
=== END ===
```

The opening marker uses `HELD` instead where `supplier-loop.md` calls for it. The outbound check in that file applies to the draft, which must say nothing about other bids. When the shop replies with a restated bid, that bid gets a new `bid_ref` that `supersedes` the old one.